Stats, transcripts and comments each appear in a video tool name available to Claude: `vidiq_video_stats`, `vidiq_video_transcript` and `vidiq_video_comments`. Two other names refer to similarity, `vidiq_similar_videos` and `vidiq_similar_thumbnails`, and one refers to IDs, `vidiq_get_videos_by_ids`. These six video-related tools are published in the Claude marketplace as part of the tool list for the vidIQ connector.